**We already have an error handler for the Compliance API. Will it cope with the Security posture endpoint, and what should the runbook say for 400, 401 and 403?**

The error body is the same as for the rest of the Compliance API, so parsing carries over.

- **400 `invalid_request_error`**: `anthropic-version` is missing or invalid, the URL has a query parameter (none are accepted), or the Compliance API is not enabled for the parent organization. Correct whatever `error.message` names.
- **401 `authentication_error`**: the key is missing, not recognized, or not a Compliance Access Key or Admin API key. Send a valid Compliance Access Key in `x-api-key`.
- **403 `permission_error`**: the key may not call this endpoint, usually because it has neither `read:compliance_org_data` nor `read:org_audit`. Use a key with either.